**Where do cache breakpoints go in a multi-turn Claude API agent? Explicit or automatic?**

Use both, each for a different part of the request. A breakpoint marks a position in the prompt for caching. Place one explicit breakpoint on the static system prefix, the portion that stays the same from turn to turn. Then turn on top-level automatic caching to cover the conversation tail, the portion that grows as the agent works. This pairing of a single explicit breakpoint with automatic caching is the recommended placement for multi-turn agents. It applies where automatic caching is available, so check that your setup offers it before relying on it for the tail.